**We built a Claude plugin and want it listed publicly. Where do we submit it?**

Submit it through the developer portal, which handles public listings in the directory. In a Claude Team or Enterprise organization, the **Directory** item in organization settings opens that portal for members who have permission to submit. Directory submissions are controlled separately from plugin availability, the setting that decides which plugins your own members can use in claude.ai and Cowork. Expect review as part of being listed: Anthropic checks plugins in the directory with automated validation and a security scan on every version.